An analyst at a translation agency holds the `user` role on self-hosted Claude Managed Agents. After a glossary agent behaved strangely at lunchtime, she messages an administrator and asks whether she must wait until tomorrow for the next automated review.

She can start one herself. Risk detection reviews agent sessions in runs called checks, and running a check is open to `admin`, `developer` and `user` alike. The other listed actions (turning the feature on or off, selecting agents, dismissing a session, and seeing what a check cost) belong to `admin` only, so she'll have to ask if she wants the cost of her run.

The timing follows simple rules. The first check starts when an administrator turns risk detection on, and after that the check runs daily, by default at 6:00 AM UTC. Only one check runs at a time.